The `name` inside a `tool_choice` of type `tool` identifies the tool Claude must call, and that tool's definition goes in `tools`. This Python SDK request forces `get_weather` on Claude Opus 5, a model that accepts forced tool use (Claude Opus 5.6, for one, returns a 400 error). Other SDKs spell the parameter differently: `toolChoice` in Java and PHP, `ToolChoice` in C# and Go.

```python
client = anthropic.Anthropic()

tools = [
    {
        "name": "get_weather",
        "description": "Get the current weather in a given location",
        "input_schema": {
            "type": "object",
            "properties": {
                "location": {
                    "type": "string",
                    "description": "The city and state, e.g. San Francisco, CA",
                }
            },
            "required": ["location"],
        },
    }
]

response = client.messages.create(
    model="claude-opus-5",
    max_tokens=1024,
    tools=tools,
    tool_choice={"type": "tool", "name": "get_weather"},
    messages=[{"role": "user", "content": "What's the weather like in San Francisco?"}],
)
```